# Comparing Wiz's Two Ports to Go: pypdf and fastText

Wiz, a cloud security company, writes its entire codebase in Go. Liron Levin, an engineer on its Data Security Posture Management (DSPM) team, used Claude Code to bring two libraries from other languages into Go. The figures come from Anthropic's customer story on Wiz, which does not identify the Claude model version.

| | pypdf | fastText |
|---|---|---|
| Purpose | PDF parsing | Data classification |
| Original language | Python | C++ |
| Original size | More than 50,000 lines | 20,000 lines |
| Resulting Go code | 18,413 lines | 5,434 lines of verified code |
| Time taken | Roughly 20 hours (10 of active development, 10 of testing) | Two days |
| Order | First | Second |

The pypdf port filled a gap in the Go ecosystem. By Wiz's account, no adequate Go library could parse PDFs, a format whose decades-old specification has hundreds of different implementations across applications and devices. The Python library carried over 20 years of development, and moving it by hand was estimated at 2–3 months of a highly specialized engineer's time.

In the fastText port, Claude Code generated Go assembly code as part of the conversion, and the result passed 100% of model validation tests.

Liran Benodis, the DSPM team lead, said of the PDF work: "This project would never have happened without Claude Code. The amount of effort and time that we would have needed to invest—we just wouldn't do it." On workload planning more generally, his estimate was that "We can do 20 to 30 times the things we did before."